`too_many_requests` is the error code that the Claude API's advisor tool (beta) places inside the tool result when the advisor model is rate-limited. The advisor is the higher-intelligence model that the executor, the model carrying out the task, consults mid-generation. Advisor calls count against the same per-model rate limit bucket as direct calls to that advisor model. A rate limit on the executor is handled differently: it fails the entire request with HTTP 429 instead of appearing in a tool result.